Tomas looks after the Linux workstations of a robotics team. His colleagues on the Mac and Windows side deliver Claude Desktop's third-party inference settings through profiles and registry policy, and he had been planning to ask each engineer to type the same settings in by hand.

Claude Desktop has a managed location on Linux too, and it is a single JSON file:

```
/etc/claude-desktop/managed-settings.json
```

Tomas places the organization's configuration at that path on every workstation. Copying the file is only part of the job, because the administrator also has to set the file's ownership and permissions correctly. Once the file sets any key other than the app-behavior keys, the managed configuration takes effect, the in-app configuration window becomes read-only, and locally authored values are ignored.